Whenever the marketing team revises its brand-voice instructions for Claude, a desktop technician copies new files to eighty laptops and chases the ones that were offline.

Her company runs Claude Desktop on 3P, the desktop app configured for a third-party inference provider. In this setup, skills and plugins are distributed through the configuration, and the recommended way is a plugin marketplace.

She hosts the marketplace in git or over HTTPS, then points to it with the `allowedPluginMarketplaces` setting. If the company manages settings in the web-based Enterprise Admin Console, she can set it there as well. From then on she rolls out an update by changing one configuration value instead of pushing files to every device.